**Q: One of our users hit cancel halfway through a reply and swears they saw several paragraphs before it stopped. When I fetch that local session from the Compliance API, the assistant turn is blank. Where did the text go?**

That turn most likely has `provenance.type` of `content_unavailable` with `reason` set to `client_aborted`. On the Compliance API's local session messages endpoint (GET `/v1/compliance/apps/sessions/local/{local_session_id}/messages`), this reason means the client closed the connection or cancelled the request before the response completed, so the response was not captured for that turn. Any partial output that had already streamed to the client is not included, which explains why your user saw text and you don't. `client_aborted` applies to assistant-role turns only.